Claude Desktop on third-party (3P) is the standard Claude Desktop application combined with a managed configuration, and that configuration activates third-party inference mode. A rollout has four steps: check that the devices can run the app, choose how the configuration will be delivered, install the app, and verify the deployment. An administrator who wants a trial before the rollout can set up a single machine first.